# Reference card: memory settings for a Go `EnvironmentWorker`

Go developers who run Claude Managed Agents sessions in self-hosted sandboxes (memory stores there are in beta) control memory through two options on the SDK's `EnvironmentWorker`. Set them in whatever code constructs the worker, a webhook handler included. The `ant` CLI worker doesn't take them and always runs with the defaults: a 15-second interval and deletions enabled.

## `MemorySyncInterval`

This option is the shortest gap allowed between two syncs of the sandbox's memory files with the store.

| Goal | Go value |
| --- | --- |
| Default | 15 seconds |
| Lowest allowed | 5 seconds |
| Ten-second gap | `10 * time.Second` |
| Memory support off | `-1` |

Python calls the option `memory_sync_interval` and writes ten seconds as `10`. TypeScript calls it `memorySyncIntervalMs` and writes `10_000`.

Treat `-1` with care (its counterparts are `None` in Python and `null` in TypeScript). A worker configured this way downloads no stores and syncs nothing. A session that has stores attached still runs, and its system prompt still describes stores that aren't there. Use the value only when none of the worker's sessions attach memory stores.

## `MemorySyncDeletions`

This option decides whether a file that the agent removes in the sandbox is also removed from the store. It changes nothing about uploads or downloads.

| Go constant | String in Python and TypeScript | Effect |
| --- | --- | --- |
| `environments.MemorySyncDeletionsEnabled` | `"enabled"` (default) | Deletes once a later sync confirms the file is still gone |
| `environments.MemorySyncDeletionsLogOnly` | `"log_only"` | Same checks, logged only |
| `environments.MemorySyncDeletionsDisabled` | `"disabled"` | Never deletes from the store |

The matching option names are `memory_sync_deletions` in Python and `memorySyncDeletions` in TypeScript.